Approval requests pile up on Fatima's dashboard from a main Claude agent and the helper agents it delegates to. She has been matching answers to requests by timestamp and guessing which agent asked.

The Python Agent SDK already supplies both identifiers in `ToolPermissionContext`, the object passed as the third argument to the `can_use_tool` permission callback. `tool_use_id` identifies the specific tool call that the prompt is for, and it is always populated when delivered to `can_use_tool`, so it works as the key for each dashboard row. `agent_id` holds the subagent's ID when the call originates from a subagent and is `None` for the main agent. In the code, `ask_dashboard` is her own function.

```python
async def can_use_tool(tool_name, input_data, context):
    who = context.agent_id or "main agent"
    if await ask_dashboard(context.tool_use_id, who, tool_name):
        return PermissionResultAllow()
    return PermissionResultDeny(message="Declined")
```